The containerized OpenShell gateway of the openshell-policy quickstart, in Anthropic's claude-quickstarts repository, runs as a container on Docker Desktop's host network. On a Mac, that host network belongs to Docker Desktop's Linux VM. It is the network where NVIDIA OpenShell's per-sandbox supervisors dial the gateway. The gateway requires mTLS (mutual TLS, in which the client also presents a certificate).